PR Steward, the agent that works on open GitHub pull requests, can make several requests that Anthropic's service allows in an Anthropic-hosted environment. Examples are merging, turning on auto-merge, force-pushing, pushing to a branch other than the pull request's, and dismissing a review. The team controls these with GitHub's branch rules. That control exists only on the branches that have rules.